**Preparing Helm values before switching environments**

Before any self-hosted Claude Managed Agents environment on GKE is switched to Agent Sandbox `v1beta1`, its sandbox images should agree with the server's release, so verify `image.tag` or `image.references` wherever they appear. A `gke.sandboxAPIVersion` setting, if you added one, has to be deleted. Both tasks make up the second step of the move and take place in every environment's sandbox values file, `cma-values.yaml`.